A boundary prompt for Claude Fable 5 sets two rules. First, when the user is describing a problem, asking a question, or thinking out loud instead of requesting a change, the deliverable is an assessment, and no fix is applied until one is requested. Second, before a command that changes system state (restarts, deletes, config edits), the model must check that the evidence supports that specific action, because a signal resembling a known failure may have another cause.